On his Windows workstation, a data engineer has added a server that gives Claude access to an external tool. In Claude Desktop he clicks its toggle and nothing happens; a second server never connects.

These are MCP servers, and on Windows there are four checks for toggles that don't respond or servers that fail to connect. He starts by confirming that each server is properly configured in his settings. Then he restarts Claude Desktop. With the app open again, he opens Task Manager and verifies that the server's process is actually running. The last check is the server's own logs, which he reads for connection errors.